A logistics startup runs a dispatch assistant that hands route planning and customer notices to helper agents. One engineer wants to change a single delegation setting, and she has written a script that reads the entire configuration and resends every value for fear of wiping the rest.

That script is unnecessary for her setup. In Claude Managed Agents (beta), an agent's `multiagent` block controls how it hands work to other agents, either as subagents or in dynamic workflows. When the stored block and the update both use the `multiagent_20261001` type, the update is merged into the stored block. Any setting she leaves out keeps its stored value. This holds at the top level of the block and also inside `subagents` or `workflows`. She can send the type plus the one setting she wants changed, and her other delegation settings survive.